Timing matters when an existing self-hosted Claude Managed Agents install on Amazon EKS moves its sandboxes from gVisor to the standard container runtime, `runc`. Finish with any sessions that rely on the gVisor class before updating the sandbox chart:

```bash
helm upgrade cma kubernetes/chart --namespace cma -f cma-values.yaml --wait
```

The reason to wait is that this step, run with the `runc` values in `cma-values.yaml`, takes away the class named `gvisor`.